`whiteboard:write:project_whiteboard` is the granular OAuth scope for the Zoom endpoint "Move whiteboards to a project", according to granular-scopes.md in the partner-built Zoom plugin of Anthropic's knowledge-work-plugins repository. Its counterpart, `whiteboard:delete:project_whiteboard`, covers "Remove whiteboards from a project". The reference also lists `whiteboard:write:project_whiteboard:admin` and `whiteboard:delete:project_whiteboard:admin` for the same two Zoom Whiteboard endpoints.